MCP setup in Claude Managed Agents touches two objects. The MCP servers form part of the agent's definition, while the references to MCP credentials are held by the session, the stateful interaction with that agent. A session keeps those references along with its conversation and its resources (files, repos, memory stores). Each such credential reference is called a vault ID.